Out of curiosity, a student picked a model with `[1m]` at the end of its name in Claude Code. Now her requests fail with `Usage credits required for 1M context`, and she has no wish to pay extra for a homework project.

The `[1m]` suffix marks the variant with the 1M-token extended context window, which her plan includes only through usage credits. Since she selected that variant explicitly, the fix is to run `/model` and choose a model without the `[1m]` suffix, which clears the error.

If the error persists after that, a 1M model ID may be set somewhere else. Claude Code can take its model from several configuration locations, which apply in priority order, so she should check those for a 1M model ID.